By Friday, Ines has a phone full of snapshots of handwritten sheets from the workshop floor, an inbox of customers asking for more candles, and two price offers from wax vendors. Each one has to be entered as an order before anyone can act on it.

Her company keeps its records in Katana Cloud Inventory, inventory management software for product businesses. Its Claude marketplace listing names a feature for this pile: "Turn paperwork into orders." The listing says that photos of production sheets, order emails and supplier quotes become manufacturing, sales and purchase orders. Those three order types cover what the workshop makes, what customers buy and what the company buys in. Ines can bring her photos, emails and quotes to Claude with Katana added, and have them turned into orders without switching apps.